The test suite for an invoice-sorting tool fakes every HTTP reply from Claude. After the team upgrades the `anthropic` Python SDK from 0.x to 1.x, the fakes no longer intercept the SDK's requests, and nothing announces why.

The cause is the SDK's HTTP layer. Version 1.x sends requests through `httpx2`, the maintained fork of `httpx`. Mocking tools that work by patching `httpx` silently stop seeing SDK traffic, since that traffic now goes through a different package. The names to look for are `respx`, `pytest_httpx` with its `httpx_mock` fixture, `vcr` and `MockTransport`.

```bash
rg -n -F -e respx -e pytest_httpx -e httpx_mock -e vcr -e MockTransport tests/
```

Each hit that mocks Claude calls is a test to edit, and the edit has to keep the test meaningful. Mocks covering the tool's own `httpx` calls to other services are unrelated and can stay.